**An organization skill now has the same name as a skill in the old version**

Going back to an old version of a library marketplace plugin can fail because an organization skill now uses the name of one of its skills. The fixes are picking a different version, uploading a version with that skill renamed, or removing the organization skill in claude.ai. The Claude Enterprise Plugins API reports this as `409 skill_name_taken`. Its other conflicts on a served-version change are a `409` lacking `error_code` (an upload or another change is still running; retry shortly) and `409 scan_pending`, which, like `400 scan_failed`, rejects a version that cannot be served under content scanning.